**My JSON schema marks `prev_page` as required but nullable, and the environments list fails validation. Who's wrong?**

The schema is. Claude Managed Agents (beta) list endpoints that lack backward pagination omit `prev_page`, the cursor for the previous page, from the response altogether. They don't set it to `null`. At present every endpoint except `GET /v1/sessions` falls in that group, environments included.

Only the sessions list carries the field, where it is `null` on the first page and otherwise holds a cursor. Make the field optional in any shared schema, and read it defensively. In Python, with `body` as the parsed JSON dictionary:

```python
if "prev_page" not in body:
    print("this endpoint has no backward pagination")
elif body["prev_page"] is None:
    print("first page of sessions")
```